**"Judge risky actions" as the default for newly onboarded agents**

To match the Claude Console, Claude Code 2.1.318 made "Judge risky actions", the `auto` permission policy, the default for two groups of tools: the MCP tools of a quickstart template and the built-in tools of a new agent. Saying "run without asking" turns that default down. The command that applies it is `/claude-api managed-agents-onboard`.